`Transcript writes are failing`, a Claude Code warning shown below the input box, clears on its own at the next successful write to the transcript file. Its disappearance doesn't guarantee a complete transcript: messages you sent while it was showing may still be missing when you resume the session later. Before v2.1.217, Claude Code dropped the failing writes with no warning, and a later `--resume` that lacked recent messages was the first sign.